Generating a very long response, up to the 128K output token limit, requires streaming when the model is Claude Opus 4.6. Developers who still call this older Opus through the Claude API can fit up to 1M tokens into its context window. For thinking, the recommended choice on Claude Opus 4.6 is adaptive thinking, which the model supports.